`POST /api/v1/host/{name}/mute` mutes a single host in the Datadog REST API. Its JSON body has two fields: `end`, a timestamp in Unix seconds, and `message`. The reverse operation is `POST /api/v1/host/{name}/unmute`. The endpoint reference in the `datadog-api` skill of Anthropic's claude-tag-plugins repository gives the mute request this shape:

```
POST /api/v1/host/{name}/mute
{"end":<unix_s>,"message":"..."}
```